A technical writer has drafted plugin instructions of her own, and she has also found a useful checklist that someone else wrote. She wonders whether both could go to Anthropic in one package.

Under the Claude for Financial Advisors Individual Contributor License Agreement v2.2, the two are handled apart. Section 5 has her represent that each Contribution is her original creation, so Section 7 (Third-Party Work) gives another route for the checklist. She may submit work that is not her original creation to Anthropic, PBC separately from any Contribution.

In doing so, she must identify the complete details of the work's source and of any license or other restriction of which she is personally aware. These include, but are not limited to, related patents, trademarks, and license agreements. The project's README currently says the plugin is not accepting contributions.